`ANTHROPIC_ENVIRONMENT_KEY` holds the environment key used in the claude-quickstarts self-hosted sandbox poller demos for Managed Agents. The user has to mint it in the Console, going to Environments, then the environment `ant apply` created, then Keys. Next the user copies the example file and adds the key to `.env`, where the example line is commented out:

```
cp .env.example .env
```

```
ANTHROPIC_ENVIRONMENT_KEY=...
```

The `CLAUDE.md` runbook tells Claude never to echo or log the key.